# How Resources Are Removed in Claude Managed Agents

Claude Managed Agents, a beta feature of the Claude API, gives each kind of resource its own removal methods, so a developer cannot assume that everything has a `delete`. The resources fall into four groups.

| Removal methods | Resources |
| --- | --- |
| `archive` only | Agents, Session Threads |
| `delete` and `archive` | Environments, Sessions, Vaults, Credentials, Memory Stores |
| `delete` only | Session Resources, Files, Skills, Memories |
| Neither; `redact` only | Memory Versions |

The first row deserves the most care. An agent is a saved configuration that sessions reference when they are created, and it cannot be deleted. The available operation is `client.beta.agents.archive` in Python and TypeScript, or `client.Beta.Agents.Archive` in Go. Session Threads follow the same pattern through `client.beta.sessions.threads.archive`.

Archiving an agent is permanent. Afterward the agent is read-only and new sessions cannot reference it, although existing sessions continue. No unarchive call exists, so archive cannot serve as a temporary pause.

Memory shows three different rules inside one family of resources. A Memory Store can be deleted or archived. A Memory within a store can only be deleted. A Memory Version supports neither operation, and its methods are `list`, `retrieve` and `redact`, as in `client.beta.memory_stores.memory_versions.redact`.

The resources also differ in beta status. Most Managed Agents calls use the `managed-agents-2026-04-01` beta header, memory store calls use `agent-memory-2026-07-22`, and the SDK sets the right one automatically. Files and Skills are out of beta and need no beta header.